**Test plan for an on-call elevation tool (Claude Enterprise, Python SDK)**

The tool under test raises a responder's spend cap with the Spend Limits API and grants temporary access through a group. It runs in a Claude Enterprise organization, uses the SDK's `client.beta.organization` namespace, and holds an Admin API key with the scopes of every API it calls.

**Case 1: the cap is recorded before any write.** The tool must read the effective limit, meaning the cap that currently applies to the member, and store it for the rollback.

```python
import anthropic

client = anthropic.Anthropic()

rows = client.beta.organization.spend_limits.effective.list(
    user_ids=["user_01AbCdEfGh"], period=["monthly"]
)

for row in rows:
    print(row.scope, row.amount, row.period_to_date_spend)
```

The test passes when the stored value exists before the cap is raised.

**Case 2: a zero spend reading does not drive a decision.** Feed the tool a row where `period_to_date_spend` is `"0"` for a busy member. The API returns that value, with no error, when the spend reading is temporarily unavailable. The tool may display the figure as information, but it must not conclude that the member has spent nothing.

**Case 3: access comes from an existing group.** The incident-responders group and the custom role that grants its broader access are provisioned ahead of time. During the incident the tool only adds the member:

```python
member = client.beta.organization.rbac_groups.members.add(
    "rbac_group_01UvWxYzAbCdEfGhIjKlMn", user_id="user_01AbCdEfGh"
)
```

Check that the returned `user_id` and `rbac_group_id` match the inputs.

**Case 4: closing the incident removes the membership.** Alongside reverting the spend limit, the tool must call `DELETE /v1/organizations/rbac_groups/{rbac_group_id}/members/{user_id}`. A run that reverts the cap and leaves the member in the group fails.